Knowledge work can involve material held in local files as well as in apps like Slack and Google Drive. Anthropic offers an agent that reaches both: it can read local files, write them, and operate across connected apps such as those two. As Anthropic described it on June 5, 2026, the agent runs inside the Claude desktop app, and its name is Claude Cowork.